`/campaign-performance` is a command in Adspirer, the Claude marketplace plugin for cross-platform ad management. It pulls performance metrics along with strategic recommendations, and it works across any connected advertising platform. Adspirer's listing gives this example, which names Google Ads as the platform and the last 30 days as the period:

```
/campaign-performance google_ads last 30 days
```